The platform lead for a game studio's internal build assistant is reviewing a fresh install of self-hosted Claude Managed Agents. He wants to know which defaults deserve a decision before other teams get in.

One of them is dynamic workflows, a beta feature in which an agent writes a script that starts many agents and merges their results. It is on by default. The deciding question is whether the organization accepts agent-written code that runs outside a sandbox. If it does, the feature should stay on.

Three situations call for adjusting it:

* One task's spending on model requests needs a limit.
* Background work is running and needs to be stopped.
* Code that an agent wrote isn't allowed to run outside a sandbox.

If none of these applies to the studio, the default can stand.